To make a skill's purpose vivid, a writer at a law-firm marketing agency pastes a sample request wrapped in `<example>` tags into its summary line. The plugin upload fails with `400`.

The Claude Enterprise Plugins API checks each `SKILL.md`, whether it sits in `skills/` or in a path that the manifest lists under `skills`. The file needs valid YAML frontmatter with a `name` and a `description`, and neither may contain XML tags. A plain version satisfies the rule:

```yaml
---
name: newsletter-draft
description: Drafts a client newsletter from a list of recent rulings.
---
```

Names must also be unique: two skills cannot share one, and neither can two commands or two agents. A command or agent in a subfolder of `commands/` or `agents/` has the subfolder in its name, except when the manifest names that file or subfolder directly.